A member of a Claude Enterprise organization might open a plain chat and then ask for something that involves running code or handling files. Instead of prompting for a mode change, Claude can continue that conversation in an isolated, Anthropic-managed cloud sandbox (a Cowork cloud session) and return the completed work to be reviewed. This behavior, which removes the up-front choice between chat and Cowork on web, desktop, and mobile, is the new unified Claude experience, shown in admin settings as Chat and Cowork unified.